Confining a Slack search to one place, or keeping one place out of it, is done with the `in:` modifier. A channel can be named directly with `in:channel-name` or identified by ID with `in:<#C123456>`. Direct messages with a particular user are reached with `in:<@U123456>`. A leading minus reverses the effect, so `-in:channel-name` leaves that channel out. Both IDs shown here are only placeholders. The slack-search skill in the Slack plugin of the GitHub repository anthropics/knowledge-work-plugins groups these four forms as its location filters.